A tooling engineer has a script that knows when a delicate database migration is in progress. He wants Claude Code to hold off on condensing the conversation until that work ends.

Condensing the conversation is called compaction, and Claude Code 2.1.105 added PreCompact hook support for controlling it. A hook is user-supplied logic that Claude Code runs on an event, in this case ahead of compaction. From 2.1.105, such a hook can block compaction in either of two ways.

The first is to exit with code 2. The second is to return this JSON:

```json
{"decision":"block"}
```

The engineer can run his check as a PreCompact hook and have it use one of these two signals while the migration is under way. Either the exit code or the JSON is sufficient to block compaction.